**Boot checks on `match.groups`, `admin_groups` and `email_domain` in the Claude apps gateway**

`managed.policies[].match.groups`, `admin.admin_groups` and `email_domain` received stricter gateway checks in Claude Code 2.1.232 (August 13, 2026). An empty entry in either groups field began failing at boot. So did a malformed `email_domain` value, meaning one that is empty or contains `@`, whitespace or commas. Previously, such values silently matched no one or granted admin access.